**Last used at** and **Cost** are two columns that were added to the API keys page of the Claude Developer Console on December 4, 2024. The same page gained sorting by any column that day. Alongside these, the Console's Usage page and Cost page each received the option to group by API key.